Documentation debt is one of six types of technical debt recognized by the tech-debt skill in Anthropic's Engineering plugin (repository anthropics/knowledge-work-plugins). The skill lists missing runbooks, outdated READMEs and tribal knowledge as its examples, the last meaning know-how that people hold but have not written down. The risk given for documentation debt is onboarding pain.